In one year a logistics company bought trucks, purchased a competitor, borrowed from a bank, bought back shares and paid shareholders. Its assistant controller has to decide where each movement of money belongs. The cash flow reference format in the financial-statements skill, from the finance plugin in Anthropic's knowledge-work-plugins repository, sorts them into two groups. Investing activities include purchases of property and equipment, purchases of investments, proceeds from sale or maturity of investments, and acquisitions net of cash acquired, so the trucks and the competitor go there. Financing activities include proceeds from issuance of debt, repayment of debt, proceeds from issuance of common stock, repurchases of common stock, dividends paid and payment of debt issuance costs, which covers the loan, buyback and dividends. Each group also has an "other" line and its own net cash subtotal.